**Q: A coworker told me the advanced MCP course on Claude Academy is all about transports. I wanted to learn sampling and roots, so should I skip it?**

Your coworker described only one part of it. The Claude Academy course "Model Context Protocol: Advanced Topics" opens with a section named "Core MCP features", which teaches three topics: sampling, log and progress notifications, and roots. Every topic lesson has a walkthrough lesson right after it, so the order is:

1. Sampling
2. Sampling walkthrough
3. Log and progress notifications
4. Notifications walkthrough
5. Roots
6. Roots walkthrough

Both subjects you want are in this first section. The transport lessons your coworker mentioned come later, in "Transports and communication".